**I'd like to graph our Claude Code self-hosted runners in Prometheus. Is there a scrape endpoint, and does it need its own port?**

There is one, and it shares a port you already have. Every runner in a Claude Code self-hosted environment (public beta on Team and Enterprise plans) serves Prometheus metrics at `GET /metrics`, on the same port as its `/healthz` health endpoint. Add each runner's health port as a scrape target.

The series include `claude_code_self_hosted_runner_active_sessions` for sessions currently running, `claude_code_self_hosted_runner_capacity` for the configured `--capacity`, and `claude_code_self_hosted_runner_last_poll_age_seconds` for the seconds since the last successful poll.